**Changing flagged-message behavior from the menu**

Kofi, a technical writer who uses Claude Code for documentation, saw his session move to a fallback model after a message was flagged by a safety classifier. He never configured that, and he would rather not edit JSON to change it.

He is seeing the default for `switchModelsOnFlag`. The key is unset out of the box, in which case Claude Code switches automatically, though it may ask first in an interactive session.

To change it, Kofi runs `/config` and finds **Switch models when a message is flagged**. It offers two options: **Switch automatically** and **Ask each time**. The key can also be written in any settings file: user, project, local, or managed. When it is `false` and no dialog can show, as in a `-p` run, the flagged request ends as an error.